Before a meeting, an investor relations officer wants to see what analysts expect her company to earn over the next two years, and how much they disagree. The consensus step of `/research-equity`, a command in the partner-built LSEG Financial Analytics Plugin in Anthropic's financial-services GitHub repository, gathers that information.

The command calls `qa_ibes_consensus` with the ticker for FY1 and FY2 estimates, the first and second forecast fiscal years. It requests four measures: EPS (earnings per share), Revenue, EBITDA (earnings before interest, taxes, depreciation and amortization) and DPS (dividends per share). The period type is "A", meaning annual. From the response it extracts the median/mean estimate, the analyst count, the high/low range and dispersion. The central estimate tells her what analysts expect, while the range and dispersion show how far apart their forecasts sit.